A junior accountant spots an entry in his firm's crypto books that he thinks should be removed entirely. He has been categorizing transactions with Claude all morning and wonders whether he can get rid of the entry from the same conversation.

He cannot do it there. According to its Claude marketplace listing, the Breezing connector, which links Claude to the crypto accounting software Breezing, never deletes records. The listing states the boundary in one sentence: "Destructive actions stay in the Breezing dashboard." The connector can still change data in other ways, such as assigning accounts to transactions, creating and applying rules, or locking closed periods, and the listing says Claude asks for confirmation before such writes. For a deletion, the place to go is the Breezing dashboard.